**How do I get an agent to remember things from one Claude Managed Agents session to the next? We run our sandboxes ourselves, if that matters.**

Use a memory store. In Claude Managed Agents, this is a collection of text documents that an agent both reads and writes, so information persists across sessions. An agent could record a project's conventions in one session and read them back in a later one.

Memory stores also work with self-hosted sandboxes, which run the agent's tool calls on your own infrastructure. In that setup your worker handles the transfer: it downloads the memory store into the self-hosted sandbox, and it syncs the contents back to the store.